# How to review a memo from `/ip-legal:clearance`

These steps are for a lawyer who receives a trademark triage memo from the clearance skill in the ip-legal plugin of Anthropic's claude-for-legal repository.

1. **Check the top of the document.** The work-product header should come first, drawn from `## Outputs` in the practice profile at `~/.claude/plugins/config/claude-for-legal/ip-legal/CLAUDE.md`. Beneath it sits the title "Trademark Clearance — First Pass (NOT AN OPINION)".

2. **Read the disclaimer before the colour.** The memo gives a GREEN, YELLOW or RED triage result with a one-sentence reason. The disclaimer above it says that a "no obvious conflicts" result means only that the triage found nothing, not that the mark is clear.

3. **Find out whether a search happened.** If none did, the memo says "No database search was run." It then lists what went unsearched: TESS, Solve Intelligence, Descrybe, CourtListener, state registries, Madrid/WIPO, and common law or unregistered-mark sources. In that case, no conclusion about availability can be drawn until a knockout or full search across those databases is done.

4. **Verify each citation.** The closing notice requires every case, registration number, statute and database result to be checked against the authoritative source before it is relied on. It identifies registration numbers, class designations and first-use dates as the most common sites of error, and it warns: "Do not cite a result you cannot open."

5. **Confirm the routing.** The Recommended next steps section includes routing to the trademark outside counsel or the in-house IP counsel named in the practice profile, so the name in the memo should match that file.